Where does the key live that signs workers' tokens? An engineer at a satellite-imagery company asks because the team replaced that key ten days ago, and the backup it is restoring on Kubernetes is three weeks old.

Self-hosted Claude Managed Agents keeps the key in its database, in the `store_config` table under `worker_token_key`. Restoring the backup therefore brings back the key from before the replacement. Because the key was replaced since the backup, the engineer deletes the restored one, and the server creates a new key when it starts. After the database swap and before the server starts, the engineer connects to `<database>` as `<role>`, the names in the server's connection string, and runs:

```sql
DELETE FROM store_config WHERE key = 'worker_token_key';
```

The deletion is called for when the key was replaced after the backup was taken, which is the team's case.